**Is anything applied while the "Apply settings from your organization?" dialog is open?**

*A tester sees this dialog in Claude Desktop. I figured it only holds back the sensitive settings and the rest of our bootstrap config is already live. Is that right?*

No, the hold covers everything. While Claude Desktop displays **Apply settings from your organization?**, the whole response from your bootstrap server is waiting on the user's consent, and not a single key from it has been applied yet. Missing settings at that point don't indicate dropped or invalid keys.

The `trustBootstrapDelivery` key, available since 1.26832.0 and set in an MDM profile or the local configuration file, skips this prompt. Left unset, the prompt is skipped only when machine-wide device management set `bootstrapUrl`.